**Q: Tracing the Claude orchestration mode example, I never see "Findings recorded." go back to the API. Bug?**

That follows from how the Python subagent loop is written. It routes each `tool_use` block by `block.name`: `report_findings` produces "Findings recorded.", `bash` is passed to `handle_bash_block`, and any other name produces the error result "unknown tool: <name>". Every outcome is wrapped the same way:

```python
{
    "type": "tool_result",
    "tool_use_id": block.id,
    "content": output,
    "is_error": is_error,
}
```

What happens next depends on whether a report was filed:

```python
if report is not None:
    return report
messages.append({"role": "user", "content": tool_results})
```

With a report, the function returns before anything is sent. Without one, all the results go to the Claude API together in one user message.